**Five minutes to get through a document's chunks**

Five minutes is the window that a Contextual Embeddings pipeline has for reusing a document it has already sent to Claude. Contextual Embeddings call Claude once per chunk, with the whole document attached, to obtain a short situating description. Working through one document's chunks in sequence fits comfortably inside that span, according to the September 13, 2024 Claude Cookbook guide on contextual retrieval. The 5-minute figure is how long the guide said the prompt cache lasts.